Escalation-flagger, the routing skill in Anthropic's claude-for-legal commercial-legal plugin, adds two things to its draft when it escalates a contract term it is unsure about. The draft flags the specific question the approver needs to decide, and it explains why the skill couldn't confidently place the term inside the playbook's fallback. The division of labor is stated in one line: "The approver narrows; the skill does not."